A Cowork project in Claude is a container for one recurring area of work. It gathers the local folders that Claude may read and write, the standing instructions it should follow, useful reference links, and a memory store dedicated to that project. Any Cowork session started inside the project opens with all of this context already in place. The project lives on the user's own computer. It isn't synced to the cloud, and it isn't shared with other people.